Every night at 8:00 PM, a New York theater's box office wants an agent to summarize the day's ticket sales. The developer's old script ran on UTC, so twice a year someone edited the hour by hand when the clocks changed.

That chore goes away with a scheduled deployment in Claude Managed Agents (beta), a resource that starts agent sessions on a cron schedule. Its cron schedules use literal wall-clock matching: the expression is compared with the local time in the chosen timezone. The expression `"0 20 * * *"` in `America/New_York` therefore fires at 8:00 PM local time whether EST or EDT is in effect.

```json
{
  "type": "cron",
  "expression": "0 20 * * *",
  "timezone": "America/New_York"
}
```

The developer passes this as the deployment's `schedule` once, and the sales summary is scheduled for the same evening hour in January and in July.